**Advice Column: A University IT Lead Gets a Link**

*Our research-writing vendor, whose tool runs on Claude, sent a link and asked us to apply to Anthropic for zero data retention. We're a university. Is this the right route, and how do we answer questions written for companies?*

The route is right. The vendor-link application is for organizations that use Claude inside a vendor's product and were asked by that vendor to apply for zero data retention or Enterprise Frontier Safeguards (EFS, in beta). Without that request, you would follow "Apply for Enterprise Frontier Safeguards". The link opens Anthropic's Verification Portal, which will call your vendor a platform or partner.

Universities supply different details. Every university, private or public, adds an accreditation ID and can leave out the registration number. A public university also adds a government web page that names it, and can skip the finance figure and the majority owner. A private university doesn't get those two omissions.

Check which entity is applying. A separate legal entity still gives its registration details, as does a government-owned or controlled lab, enterprise or fund. For comparison, a public body such as a government agency provides a government page naming it and can skip the finance figure, majority owner and registration details. If the portal asks an agency for a business check, the agency should talk to its account team or Anthropic support before starting it.

Then choose the applicant. An individual account can't apply. The person must be Organization Admin in your Claude API organization and in each organization already linked to it in the portal, signed in with a work email on your domain. Your security contact needs an address on that domain and must be reachable 24/7.